**Our Anthropic workspace still has External Storage attached, but Terraform shows `none` for safeguards storage. I read that as zero data retention being what applies. True?**

That reading is correct. For `inference_data_privacy.safeguards_storage` in the Anthropic Terraform provider's `anthropic_beta_workspace` data source, `none` means that the organization's zero data retention applies, even if External Storage is still attached to the workspace. An attached store is therefore consistent with `none`. The attribute reports where data retained by Anthropic's safeguards systems goes, and its other two options are `external` (the External Storage named by `external_storage_id`) and `internal` (no External Storage). A recent change may not have taken effect yet.